The cowork-plugin-customizer skill in Anthropic's knowledge-work-plugins repository has a naming rule for the packaged output. Claude is told to give the `.plugin` file the name of the original plugin directory, so a directory called `coder` yields `coder.plugin`. The plugin and its files must not be renamed during customization. The only permitted changes are replacing placeholder values and updating content.